**What should my hook endpoint return if all it does is save conversations?**

Return `allow` every time:

```json
{"action": "allow"}
```

That is the real-time archival pattern for Inference hooks, the Claude Enterprise feature in which Anthropic calls your AI security server with the conversation transcript before inference runs. Your server stores each transcript as it arrives and lets the request proceed. It's a push-based alternative to polling the Compliance API, where you call Anthropic's API to retrieve data after the fact.

An archive built this way holds what the hook is sent. System prompts and tool definitions are never included, and prompt frames (the request bodies for prompt checks) carry no raw file or image bytes.